Yoonseok Yang is the co-founder of Pensive, a company that builds AI teaching assistants with Claude. He started it during his undergraduate years at UC Berkeley, after experiencing the limits of a large university firsthand. In Anthropic's case study on the company, Yang said, "UC Berkeley is a huge public school where the student-to-teaching assistant ratio and support are limited compared to private or smaller schools."